**Building a plugin change log**

Platform engineer Jonas announces internal Claude plugin news in a team channel by hand, and he keeps missing changes that colleagues make. He also wants a rough sense of whether people switch the plugins on.

The Compliance API's feed, `GET /v1/compliance/activities`, carries both kinds of event. Changes to a plugin itself appear as `claude_plugin_created`, `claude_plugin_updated`, `claude_plugin_replaced`, `claude_plugin_deleted` and `claude_plugin_version_created`, the last meaning that a new version of the plugin was created. A user's choice for their own account is different: turning a plugin on appears as `claude_plugin_enabled`, and turning it off as `claude_plugin_disabled`. Jonas uses the first five types for his change log and a second query for uptake:

```http
GET /v1/compliance/activities?activity_types[]=claude_plugin_enabled&activity_types[]=claude_plugin_disabled
```